`sandbox.ripgrep` points the Claude Code sandbox at a ripgrep binary of your own instead of the one Claude Code uses. A typical reason is a platform that needs a differently built `rg`. The value is an object with `command`, the path to the binary, and an optional `args`, an array of arguments to prepend. It goes in user or managed settings.

```json
{
  "sandbox": {
    "ripgrep": {
      "command": "/usr/local/bin/rg"
    }
  }
}
```